**A model bake-off with a hidden variable**

To choose a model for a code review bot, an engineer at a verified company runs one test set against four Claude models on the Claude API and leaves optional settings blank. The runs aren't like for like, because the effort parameter, which steers how much a model thinks, has different defaults.

| Model | Input / output per million tokens | Adaptive thinking | Default effort | Knowledge cutoff |
|---|---|---|---|---|
| Claude Mythos 5 | $10 / $50 | Always on | `high` | Jan 2026 |
| Claude Opus 5.6 | $4 / $20 | Always on | `medium` | Oct 2026 |
| Claude Sonnet 5.6 | $2 / $10 | Always on | `medium` | Oct 2026 |
| Claude Haiku 5.5 | From $0.10 / $0.50 | Yes | `medium` | Jun 2026 |

All four share a 1M-token context and 128K maximum output. Setting effort explicitly in every run removes the mismatch.